A project folder might hold an XML export, a GIF, a Python script (.py), a notes file (.txt) and a JSON dump. Claude can process every one of these with code once they are uploaded through the Files API. CSV files, Excel workbooks (.xlsx, .xls), JPEG, PNG and WebP images, and other text files such as .md are covered as well. The component that handles them is the Python environment inside the Claude API's code execution tool.